**Passing custom commands between Zoom Video SDK for Linux participants**

When participants need to exchange custom command messages, the sender calls `sendCommand(user, data)` with the target user and the command data, and the receiver gets it through `onCommandReceived()`, implemented in its delegate. The Zoom plugin's singleton-hierarchy guide, part of the partner-built plugins in anthropics/knowledge-work-plugins, names the object for this the Command Channel: `IZoomVideoSDKCmdChannel`, which the SDK object hands out through `getCmdChannel()`.

```cpp
video_sdk_obj->getCmdChannel()->sendCommand(user, "custom-command-data");
```